A business-planning tool concatenates an annual report and a competitor spreadsheet into one prompt, with nothing to show which text came from which file. When giving multiple documents to current Claude models (Claude 4.6 and later models and Claude Haiku 4.5), wrap each one in `<document>` tags. Inside, a `<source>` subtag names where the document came from and a `<document_content>` subtag holds its text. Other metadata can get subtags too.

```xml
<documents>
  <document index="1">
    <source>annual_report_2023.pdf</source>
    <document_content>
      {{ANNUAL_REPORT}}
    </document_content>
  </document>
  <document index="2">
    <source>competitor_analysis_q2.xlsx</source>
    <document_content>
      {{COMPETITOR_ANALYSIS}}
    </document_content>
  </document>
</documents>

Analyze the annual report and competitor analysis. Identify strategic advantages and recommend Q3 focus areas.
```

The tags make each file's boundaries and metadata clear to Claude. The query follows the closing `</documents>` tag, which keeps the long material at the top of the prompt.